After each edit to his agent's instructions, Luca types whatever question comes to mind, so no two runs can be compared. He needs a small, fixed set of messages to send every time.

The SRE / Incident Response Agent breakout of Anthropic's agent-sdk-workshop repository provides four test prompts for its mock checkout incident. The first is the default:

```text
checkout is alerting on error rate, investigate
Is there a runbook for this? Walk me through it.
Has something like this happened before?
What would you do if the rollback doesn't fix it?
```

The default starts the investigation. The second prompt asks for the runbook steps, the third points at the mock post-mortems of past incidents, and the last asks about a plan beyond the rollback. Luca can reuse all four after every change to the system prompt or components.